**Quick way to test my Google credentials before calling Claude?**

*Setting up Claude Models on Google Cloud (Anthropic managed). Can I verify auth without writing code?*

Yes. Ask the gcloud CLI to print an access token from Application Default Credentials (ADC):

```bash
gcloud auth application-default print-access-token
```

ADC is where the SDK client for Claude Models on Google Cloud (Anthropic managed) gets its token when you pass no other credential, so this command checks that ADC is working. For local development, `gcloud auth application-default login` sets ADC up. Permission is a separate check: Google Cloud's gateway also verifies the caller's IAM permission on each request and returns an HTTP 403 error when it is missing.